**Kodif in Four Stages: From Uber to AI Oversight**

Anthropic's case study of Kodif, a customer support automation company, gives no dates, but its account can be followed in stages.

**Stage 1: Experience at Uber.** Kodif's founders built Uber's customer service automation platform. The estimated saving to Uber was $5-6 billion annually. From that work they saw an opportunity to use AI to make support a strategic asset instead of a necessary expense. Co-founder and CEO Chyngyz Dzhumanazarov said that most companies regard support as "a necessary evil" and throw more people at the problem rather than investing in technology.

**Stage 2: Early experiments.** Traditional machine learning showed its limits. One ticket classification system took two PhD data scientists a month to build, and Claude could match or exceed it with minimal engineering effort. The Claude version in that comparison is not specified.

**Stage 3: Deployment in Amazon Bedrock.** Getting Claude running took minimal engineering resources. "It's just as easy as hitting the API," Dzhumanazarov noted. For clients in industries where data protection is paramount, the security and reliability of Claude in Amazon Bedrock proved essential. Kodif can also rapidly test and implement new Claude models upon release, using Bedrock's infrastructure.

**Stage 4: The expected future.** This stage is a prediction rather than a result. Dzhumanazarov said: "In the next few years, AI agents will handle most support work, with humans shifting to an oversight role managing these systems." He added: "We don't want to eliminate customer service jobs—we want to elevate them."